Managed Agents, which compacts a session's conversation history automatically on platforms such as the Claude API, has no threshold compaction listing on Claude Models on Google Cloud (Google managed), Microsoft Foundry (hosted on Anthropic) or Microsoft Foundry (hosted on Azure). For these three, threshold compaction appears only under the Messages API, in beta, where a developer opts in with a `compact_20260112` edit in `context_management.edits`.